**Q: What's the endpoint to fetch one memory store by ID?**

Send a GET request to `/v1/memory_stores/{memory_store_id}`. This is the Retrieve a Memory Store endpoint of the Claude API, and it is in beta. A memory store is a named, workspace-scoped container for agent memories in Claude Managed Agents. Put the store's ID, which starts with `memstore_`, in place of `{memory_store_id}` at the end of the path:

```
GET /v1/memory_stores/{memory_store_id}
```

On Anthropic's own API host, the full URL is `https://api.anthropic.com/v1/memory_stores/$MEMORY_STORE_ID`. Anthropic's example request for this endpoint includes the beta header `anthropic-beta: agent-memory-2026-07-22`. A successful call returns a 200 response with a `BetaManagedAgentsMemoryStore` object describing the store.